**`register` and `on`**

`register` is the function that a Claude Code mod's code file, the hooks module, exports. Claude Code (v2.1.287 or later) calls it when the mod loads and passes in a function named `on`. Every call to `on` registers an event handler, called a hook, for the event it names. In JavaScript:

```javascript
let calls = 0

export function register(on) {
  on('tool.call', async ($, e, next) => {
    calls += 1
    return next(e)
  })
}
```